The `ship-your-first-managed-agent` directory of Anthropic's cwc-workshops repository includes these files:

```
agent.py            the stubs Claude Code fills in
check.py            headless check of each part against the live API
CLAUDE.md           instructions Claude Code reads
AGENTS.md           the same instructions, for other coding agents
skills/             incident-triage-runbook, postmortem-report
solutions/agent.py  reference implementation
```

In the "Ship Your First Managed Agent" workshop, Claude Code reads `CLAUDE.md` and completes the stubs in `agent.py`. Each part is verified by `check.py` against the live API, and a finished reference version sits under `solutions/`. The `skills/` folder holds two skills.